**I always assumed that everything we send through the Claude API or Claude Enterprise ends up training the next model. Is that right?**

No, the default is the opposite. Anthropic doesn't train its models on the data you generate when using its commercial products, such as Claude Enterprise and the Claude API, unless you choose to allow it.

One way an organization can make that choice is the Development Partner Program. It's opt-in: an eligible organization voluntarily allows Anthropic to use its Claude Code sessions to improve Anthropic's services, model training included. An organization that hasn't joined keeps the default. Accounts on a zero data retention agreement can't join the program. Anthropic's Privacy Center has more on how it handles data.